`-h`, added to the `cma-server-admin login` command, lists that command's other flags. The command is the terminal login for a self-hosted Claude Managed Agents server, through which a developer signs in with the identity provider before using the `ant` CLI. "Other" here means flags besides `-listen`, which developers add when a redirect URI other than `http://127.0.0.1/callback` is registered.

```bash
./cma-server-admin login -h
```